**I figured an older Sonnet would save money on bulk product descriptions, so I pinned our Claude batches to Sonnet 4.6. Good call?**

On per-token price, no. In the Message Batches API, Claude Sonnet 4.6 costs $1.50 / MTok input and $7.50 / MTok output (MTok is one million tokens). Claude Sonnet 5, Claude Sonnet 5.5 and Claude Sonnet 5.6 each cost $1 / MTok input and $5 / MTok output, a third less on both sides.

Suppose a batch uses 2 million input tokens and 8 million output tokens. On Claude Sonnet 4.6 that is $3 plus $60, or $63. The same token counts on any of the three Sonnet 5 models come to $2 plus $40, or $42.